Claude Managed Agents sessions in an organization's default workspace might go uncounted and unstopped by that workspace's monthly cap. The same is true of Claude Console usage such as playground, and of Claude Code or Claude Desktop usage by members who sign in with a Claude Console account and use the default workspace. On Claude Platform, the control that covers every one of these cases is the organization's spend limit, not the default workspace's spend limit.